**Sidebar inside Zoom vs. Zoom meetings inside my product: which SDK for each?**

A sidebar inside Zoom calls for the Zoom Apps SDK, and Zoom's meeting interface inside your product calls for the Meeting SDK. This rule comes from the `zoom-apps-sdk` skill in the partner-built Zoom plugin for Claude, part of Anthropic's knowledge-work-plugins repository on GitHub. The skill maps “I want a sidebar app inside Zoom” to the Zoom Apps SDK and “I want to embed Zoom meeting UI inside my product” to the Meeting SDK. The deciding point is which side hosts the other: a Zoom App runs within the Zoom client, whereas the Meeting SDK puts the meeting UI in your website or desktop app.